**How do I build an agent whose configuration lives entirely in code?**

Q: I've shipped a few agents already, and for the next one, a PR reviewer, I want no dependence on settings files. What does that look like with `claude-agent-sdk`?

A: That pattern is an SDK-only application. In the Python Agent SDK you pass `setting_sources=[]` to opt out of the filesystem setting sources, then define subagents and allowed tools programmatically:

```python
import asyncio
from claude_agent_sdk import AgentDefinition, ClaudeAgentOptions, query


async def main():
    async for message in query(
        prompt="Review this PR",
        options=ClaudeAgentOptions(
            setting_sources=[],
            agents={
                "code-reviewer": AgentDefinition(
                    description="Reviews code changes",
                    prompt="You are a code reviewer. Report issues in the diff.",
                ),
            },
            allowed_tools=["Read", "Grep", "Glob"],
        ),
    ):
        print(message)


asyncio.run(main())
```

The empty list needs a release newer than 0.1.59, and managed policy still loads regardless.